A museum-audio-guide vendor generates the reach of Claude's content-system login from a config file. One environment yields no hosts at all, and another yields ten paths, one of them 150 bytes long.

Both would be refused by the Claude Tag API (beta, Claude Enterprise organizations only). A credential in a Claude Tag Bundle applies where Claude's request matches its hosts and its path prefixes, and both lists have limits. `allowed_hosts` needs 1 to 100 entries. `path_prefixes` takes at most 8 entries of up to 128 bytes each. Outside these limits, the response is `400` with no error code.

The first environment needs at least one host. The second can use shorter, shared prefixes: `/v1/tours/` covers every path under it. Widening an existing credential that way requires sending the secret again, or the update returns `400` with `credential_auth_required`.